**I came across a skill called design-mcp-workflow in anthropics/knowledge-work-plugins. What is it for?**

It belongs to the partner-built Zoom plugin in that GitHub repository, a Claude plugin for planning, building, and debugging Zoom integrations. The file is `partner-built/zoom-plugin/skills/design-mcp-workflow/SKILL.md`, and its job is to design a Zoom MCP workflow for Claude, meaning a setup in which Claude works with Zoom through MCP tool calls. Its description names three occasions for using it: deciding whether Zoom MCP fits a task, planning tool-based AI workflows, and separating MCP responsibilities from REST API responsibilities.